**Managed MCP configuration in Claude Code**

Managed MCP configuration is the Claude Code feature for limiting which Model Context Protocol (MCP) servers run in an organization. It answers the organization-wide question of which servers are allowed to run at all. Separately, Claude Code permissions can be configured for MCP servers, so the permission settings that users and organizations control directly extend to connected servers too.